**I'm new to this and keep reading "Slack defaults" in Claude Tag. Are those something Slack itself ships with?**

No, they belong to your organization. In Claude Tag, Slack defaults are the organization-wide values set in claude.ai. They are one of three levels that can supply a channel's setting, alongside the workspace and the channel itself.

The Claude Tag API (beta, Claude Enterprise only) reports the origin of each value in a channel's `sources` object, where two similar names mean different things. The type `slack_default` means that the value comes from your Slack defaults. The type `default` means that no level sets the value, so the built-in one applies.